**Checklist before adopting structured outputs**

Four checks settle whether structured outputs, the Claude Platform capability that makes Claude's responses follow a schema, fit an existing deployment.

**1. Is the model supported?** Look for the exact model ID here.

| Family | Model IDs |
|---|---|
| Fable | `claude-fable-5-2`, `claude-fable-5-1`, `claude-fable-5` |
| Mythos | `claude-mythos-5-2`, `claude-mythos-5-1`, `claude-mythos-5`, `claude-mythos-preview` |
| Opus | `claude-opus-5-6`, `claude-opus-5-5`, `claude-opus-5`, `claude-opus-4-8`, `claude-opus-4-7`, `claude-opus-4-6`, `claude-opus-4-5-20251101` |
| Sonnet | `claude-sonnet-5-6`, `claude-sonnet-5-5`, `claude-sonnet-5`, `claude-sonnet-4-6` |
| Haiku | `claude-haiku-5-5`, `claude-haiku-4-5-20251001` |

Teams on Claude 5.5 or an earlier model should follow the separate structured outputs guidance for those models.

**2. Is the platform covered?** Structured outputs are stable on Microsoft Foundry, Claude Models on Google Cloud (Anthropic managed and Google managed alike), Claude Platform on AWS, Amazon Bedrock, Amazon Bedrock (bedrock-runtime) and the Claude API.

**3. Is it clear what gets retained?** The feature's Zero Data Retention (ZDR) eligibility is qualified, and restrictions apply to Covered Models. Neither the prompts nor Claude's outputs are stored. One item is cached, the JSON schema, and it stays for up to 24 hours since its last use. The same terms hold for both structured outputs features: JSON outputs (`output_config.format`), and strict tool use (`strict: true` on tools), which runs through the same grammar pipeline.

**4. Does the code allow for a mismatch?** A response might, in rare cases, not match the schema. When the model is later than Claude 5.5, a stop reason can signal that this occurred, so the application has something to inspect before it passes the data along.